# Briefing: vendor DPAs under the dpa-review skill

**Scope.** This briefing covers how dpa-review, a skill in the privacy-legal plugin of Anthropic's claude-for-legal repository, handles a vendor's Data Processing Agreement (DPA) when the user's company is the controller. The skill calls this a protective review and measures each clause against the controller-side playbook, on the assumption that vendor DPAs try to give the controller nothing.

**Missing visibility.** Without a subprocessor list, the vendor must be asked for a published current list and advance notice as the playbook specifies. Without audit rights, the least the skill accepts is an independent audit report.

**Vague or broad wording.** The skill says that "industry standard security" means nothing. Claude is to require either an annex listing specific controls or a reference to a named standard, such as SOC 2 or ISO 27001. Permission to use data for "service improvement" is read as potential training on the controller's data, so the clause is to be struck and processing limited to providing the service to the controller.

**Transfers.** If no international transfer mechanism appears, Claude is told to research the one currently operative for the corridor in question. That research covers origin and destination jurisdictions, the applicable regime, any adequacy decision and any supplementary measures, with primary sources cited and checked for currency.

**Privacy policy.** A signed DPA can't promise what the privacy policy doesn't cover, and the reverse also holds. The skill therefore checks whether the policy lists the DPA's purposes, whether any clause resembles a sale under CCPA when the policy says "we never sell data", and whether the subprocessor list matches the categories the policy names. Mismatches are flagged, and the skill notes that a stale policy is the usual cause.